**Glossary of terms for migrating a harness to preserved thinking**

These terms apply to Claude API integrations on models with preserved thinking: Claude Fable 5.2, Claude Mythos 5.2, Claude Fable 5.1, Claude Mythos 5.1, Opus 5.5+, Sonnet 5.5+ and Claude Haiku 5.5.

**Prefix check.** Each `thinking` block's `signature` records the `system` prompt, the `tools` and every message before the block. When the block is sent back, the API recomputes that record from the request and requires a match.

**Break.** A conversation breaks when an edit to already-sent content invalidates the thinking blocks after the edit.

**Assumptions.** Five items are fixed before measuring: scope, traffic classes, platform and model, enforcement status, and quality bar.

**Baseline.** Three measurements are taken on the slice, the set of captured conversations that gets replayed. They are the share of conversations with a break, the distribution of first-break turns, and the slice's replayed-thinking coverage.

**Cause.** A cause is one kind of edit that the harness makes. Its profile lists the `pattern`, the place in the code that makes the edit, whether the edit is deliberate, and the turns of reasoning it costs. Reasoning lost determines the ranking of causes.

**Measured and decided.** This status belongs to a cause that has no append-only form, meaning no way to get the same effect by only adding to the transcript. The entry states which `prefix_mismatch_behavior` value was chosen (`"error"` or `"drop_block"`) and what keeping the shape costs, so that a later engineer does not reopen the question.

**Production alert.** The alert fires on the first `prefix_binding_mismatch` entry in each conversation and ignores the total. A stale block fails again on every later request that replays it, so a raw count overstates the damage.